**BigQuery Data Analysis Skill: topic-to-file mapping**

BigQuery Data Analysis is Anthropic's example of an Agent Skill organized by domain. Its `SKILL.md`, the main file, tells Claude which reference file holds which topics:

| Topics | File |
|---|---|
| Revenue, ARR, billing | `reference/finance.md` |
| Opportunities, pipeline, accounts | `reference/sales.md` |
| API usage, features, adoption | `reference/product.md` |
| Campaigns, attribution, email | `reference/marketing.md` |

The same file also offers ready-made `grep -i` commands for finding specific metrics, one of them being:

```bash
grep -i "pipeline" reference/sales.md
```